Three separate jobs sit on one developer's list at a dental lab network: chart activity events, export old chats, and clear out abandoned projects in Claude Enterprise. The person who can create the key is an organization owner, and the developer wonders whether that is enough.

It is, because all three jobs fall under the Compliance API. An Enterprise Admin API key has four Compliance API scopes available: `read:compliance_activities`, `read:compliance_user_data`, `read:compliance_org_data` and `delete:compliance_user_data`. These four are the whole menu for an organization owner, who may select them only on a key for their own organization.

Here the jobs map to `read:compliance_activities`, `read:compliance_user_data` and `delete:compliance_user_data`. Before the developer writes any code, someone should confirm that the Compliance API is turned on, since none of the four scopes works while it is off.